**"Checksum mismatch" when starting a task**

An events planner starts a task in Claude to sort her vendor spreadsheets. The app shows **Failed to start Claude's workspace** with "Checksum mismatch" underneath, and she suspects her spreadsheets are corrupt.

The message concerns a download. Claude Desktop on third-party (3P) fetches a VM workspace bundle from `downloads.claude.ai`. When that download fails, or the downloaded file does not pass verification, the app shows **Couldn't download Claude's workspace** or **Failed to start Claude's workspace**, with the download error below it. That error can begin with, for example:

- "Claude's workspace download was not the expected file"
- "Claude's workspace download could not be unpacked on this computer"
- "Checksum mismatch"
- "Download failed"
- "Request error"

Starting or opening a task triggers another attempt, which is enough if the earlier one was only interrupted.